**How do I tell that Claude's tool call was cut off?**

*With eager input streaming on, I run any `tool_use` block whose input parses. Isn't a successful parse proof that it's complete?*

It isn't. When `eager_input_streaming` is set, the Claude API sends tool input unbuffered, and a truncated input usually parses as a valid partial object. The signal that catches truncation is `stop_reason`, the field that says why the response ended. Any value other than `tool_use` can cut a `tool_use` block off in the middle of its input.

Gate execution on this condition:

```python
stop_reason == "tool_use"
```

If it is false, run no tools from that response. A response ending on `max_tokens`, for example, may contain a file body that stops partway and still parses. Keep schema validation too; the two checks work together.